A design mockup for a catering company's admin console shows clickable column headers: sort by name, sort by last change, oldest first. The developer went looking for a sort parameter to send with each list request.

None exists in the Claude Tag API, the beta that Claude Enterprise organizations use to manage Claude Tag in Slack. Every list comes back newest first by `created_at`, and no other order is available. The field is `createdAt` in the Java and PHP SDKs and `CreatedAt` in C# and Go.

The console can show newest-first straight from the API. For any other ordering, it fetches the whole list, following `next_page` until it is `null`, and sorts the records in its own code. Sorting only one page would mislead, since that page is just a slice of the newest-first sequence.